An IT administrator at a logistics company, Demetrius, sends a calendar reminder every quarter asking four hundred employees to go through Claude and delete old chats by hand. Few people do it, and he would rather decide at the company level how long the organization's data is kept.

His company is on the Claude Enterprise plan, which offers what he is after. Enterprise plan customers can set custom retention timelines for their organization's data, meaning the organization chooses the retention period itself. Individual chat deletion, available on both Team and Enterprise plans, works differently: it removes a chat from the user's visible history, while Anthropic also retains data in backend systems. Demetrius should note that custom retention timelines are described for Enterprise customers specifically, so a partner company on a Team plan should not assume it has the same option.